A data engineer added her company's database plugin to Claude Code this morning. She now needs to sign in, point it at the right organization, and find out what she is able to do once connected.

The SingleStore plugin for Claude Code handles this with one slash command:

```
/singlestore-setup
```

The command connects to SingleStore via the hosted MCP. It verifies OAuth sign-in, selects an organization and reports capabilities. Each step answers one of her needs: the OAuth check confirms the sign-in, the organization selection settles which organization she is working in, and the capabilities report tells her what is available.

The plugin, made by SingleStore, includes a connector that connects to `mcp.singlestore.com`. Its other slash commands are `/singlestore-explore`, `/singlestore-local` and `/singlestore-query`.